**Q: I maintain our corporate proxy, and Claude Code traffic goes through it with a custom CA. Is anything changing in the request paths that my rules need to handle?**

Yes. Claude Code 2.1.352 changed Pro, Max and Ultra sessions that have custom certificate or TLS settings: some of their model requests now use paths under `/v1/messages/`.

The same release announced a wider change. On January 5, 2027 or later, all paid subscriptions behind a proxy or custom CA will send some requests to paths under `/v1/messages/`.

Anthropic's guidance is identical for both stages: proxy rules should match the `/v1/messages` prefix. A rule written for the prefix covers the paths beneath it, both for the sessions changed in 2.1.352 and for the later rollout.